# How to inventory every plugin in a Claude Enterprise organization

The Plugins API, which is available to Claude Enterprise organizations only, lists plugins at `GET /v1/organizations/plugins`. Use an Enterprise Admin API key with the `read:plugins` scope.

1. **Choose a page size.** The `limit` parameter defaults to 20 and has a minimum of 1. Its maximum is 100 for plugins, installation settings, and shares, and 1,000 for versions and marketplaces. Rows arrive newest first in every list.

2. **Follow the cursor.** Each response includes `next_page`, an opaque cursor string. Send it back unchanged as the `page` parameter, without parsing, editing, or building it. Stop when `next_page` is `null`.

3. **Keep going after a short page.** The plugin list can return fewer than `limit` rows, or none, while `next_page` is still set. The list iterators in every SDK except PHP allow for this, and so does the CLI unless you use `--format raw`. In PHP and cURL, request each page yourself.

4. **Budget the reads.** Every Plugins API `GET` endpoint and marketplace validation share 300 requests per minute for each organization. Writes have their own limit of 60 per minute. The count covers all of the organization's keys, so a second key adds no capacity. It is separate from the organization's other Admin API limits.

5. **Know whose limit you spend.** A read that passes `organization_id` counts against the organization the key was created in. If the key has no organization of its own, the read counts against the parent organization.

6. **Store unfamiliar values as plain strings.** Component types, `reach`, scan fields, marketplace `source`, and error codes might gain new values at any time. Record a value you do not recognize and continue the inventory.